Rule R1 of the `k12-lesson-differentiation` science reference, in anthropics/k12-teacher-skills, defines the teacher plan as a single document organized by lesson phase, which the teacher can use instead of or alongside the original lesson. Phases where all students work together, namely Launch Phenomenon, Sensemaking Discussion and Synthesis, are written once. Phases where students work independently, namely Investigation and the explanation/CER (claim, evidence, reasoning) task, show all three tiers in stacked labeled blocks.